A quiet week produces a brief memo on the Research Desk, the Claude Managed Agents workshop sample that reads SEC filings: when no watchlist company has filed since the desk's notes were written, the agent states that and keeps it short. The memo's specified contents are the companies that filed since the previous memo with what changed, two or three themes across the watchlist, and the stale desk notes due for a refresh next. Anthropic's anthropics/cwc-workshops repository defines all of this in `research-desk/prompts/memo_task.md`.